Detaching a Claude Tag Bundle from a Slack channel and attaching it again later brings back the identifier that the attachment had before. That identifier is the Bundle target ID, which stays fixed for each pair of Bundle and channel or workspace. A Slack channel ID or workspace ID can't stand in for it, because the value is opaque and never equals either one. This behavior belongs to the beta Claude Tag API for Claude Enterprise organizations.